**Inputs for Delete RBAC Group**

*What does the delete call need? Group name, ID, version header?*

It needs the group's ID. The Claude API's Delete RBAC Group endpoint has a single path parameter, `rbac_group_id`, a string that holds the ID of the RBAC (role-based access control) Group you want gone. An ID looks like `rbac_group_012rppKaSVsmTo6NqRDXQXNF`, and it goes at the end of the URL:

```
DELETE /v1/organizations/rbac_groups/{rbac_group_id}
```

The endpoint also accepts an `anthropic-version` header, a string that is optional here, for example `anthropic-version: 2026-10-21`. Only Claude Enterprise organizations can use the endpoint, and groups with source type `"scim"` (provisioned by an identity provider) can't be deleted this way while a directory is connected.